**Managing federation issuers through the Claude API**

To manage federation issuers programmatically, the Claude API offers five actions: adding a new issuer, viewing the list of issuers, reading one issuer by ID, changing an issuer, and archiving one. Each action is a GET or POST request, and every path begins with the same prefix:

```
/v1/organizations/federation_issuers
```

Together these create, list, get, update and archive operations make up the Federation Issuers endpoints. A caller authenticates to them with an `org:admin`-scoped OAuth access token, since Admin API keys are refused.